**Comparison: `allowLocalBinding` and `allowLocalPorts` in Anthropic Sandbox Runtime (srt)**

srt's network policy denies all access by default. Remote destinations are opened through `network.allowedDomains`, an array that accepts wildcards such as `*.example.com` and an optional port suffix such as `api.example.com:443`. An entry with no port matches every port, and an empty array means no network access. Two further settings deal with direct use of local ports, and they differ in scope and platform.

| | `network.allowLocalBinding` | `network.allowLocalPorts` |
|---|---|---|
| Value | Boolean, default false | List of ports, e.g. `[5432]` |
| macOS | Bind and accept on any local port; connect to `localhost` on any port | Connect directly to the listed `localhost` ports; no binding or accepting |
| Windows | Connect to loopback addresses on any TCP or UDP port; part of the machine-wide install | Not available (macOS only) |
| Linux | Ignored | Not available (macOS only) |

Linux ignores `allowLocalBinding` because the sandbox there has a network namespace of its own. The loopback inside that namespace can always be used, and it is not the host's loopback.

On macOS, a command that only needs to connect to something on `localhost` port 5432 is covered by the narrower setting, while a command that must itself listen on a port needs `allowLocalBinding`.

```json
{
  "network": {
    "allowedDomains": [],
    "deniedDomains": [],
    "allowLocalPorts": [5432]
  }
}
```

The narrower setting carries a warning. Whatever listens on a listed port runs outside the sandbox, so a local proxy on that port carries traffic past the allowlist.